A data retention exemption that covers the Cyber Verification Program removes one step on Claude Models on Google Cloud (Google managed): the project doesn't need to opt in to Enterprise Frontier Safeguards (EFS), which is in beta. The exemption is Anthropic's authorization to use Claude Fable or Claude Mythos models under Legacy ZDR.